Where a file came from decides whether it can be fetched back out of the Claude Files API. A photo or report that a developer uploaded can be referenced by its `file_id` in Messages API requests, listed, inspected and deleted, but it cannot be downloaded again. Output created by skills or by the code execution tool can be. In Python, the call subject to this restriction is `client.files.download(file_id)`, used with no beta header on SDK 0.124.0 or later. The Files API itself is unavailable on Amazon Bedrock and Google Vertex AI.